Marco maintains a weather-data MCP (Model Context Protocol) server. He has noticed two ways of describing a server's metadata and worries that he will end up tracking two formats that slowly drift apart.

The two formats are `server.json` and Server Card. The `server.json` schema, which describes a server's identity, packages, runtime configuration and capabilities, belongs to the MCP Registry Working Group. The Server Card format belongs to the separate Server Card Working Group. The Registry Working Group's charter counts it as a success criterion that the `server.json` schema and the Server Card format stay aligned with no unintentional divergence, and the two groups coordinate so that Server Card remains a coherent subset of `server.json`. The alignment work item is listed as In Progress, targeted for Q2 2026 and championed by @tadasant, so Marco should read alignment as a goal being worked toward.